Pull-based integration is the easier of the two ways to implement a Claude ticket router within a support workflow. It means that your code fetches the latest tickets on a schedule and routes them when it fetches them. Push-based integration, in which the support ticket system sends webhook events to your service, is more web-scalable but requires a public endpoint and is not as easy to implement.